**One rule for how a publisher's tools pass files**

At a magazine publisher, five internal tools send layouts and PDF proofs to Claude over the Claude API. Some pass web links to drafts that editors keep moving around, and the engineering lead, Farah, wants every tool to send the file itself. Reminders in code review have not worked.

An organization admin can enforce this in the Claude Console. On the **Capabilities** page (platform.claude.com/settings/capabilities), the admin turns off **Allow images and PDFs by URL**, which is on by default. Images and PDFs with a `url` source then stop working, while base64-encoded and `file_id` sources continue.

Farah should allow up to an hour for the change to apply before testing it. The setting is available only on the Claude API, Claude Platform on AWS, and Claude Models on Google Cloud (Anthropic managed).